**Q: Our internal audit team signs off on each Claude Enterprise organization twice a year, and none of us are Console administrators. Must we request admin rights just to look at security controls?**

You don't need them. The Compliance API has a Get effective organization settings endpoint that returns the settings in force for one organization linked under your parent, and it works without administrator Console access. What it takes is a Compliance Access Key with the `read:compliance_org_data` scope.

Fetch the enforced values and compare them with your documented baseline. The controls you can attest this way include retention windows, content redaction, single sign-on enforcement, the IP allowlist, and session duration. Each call covers one linked organization. The endpoint is enabled per parent organization, separately from the rest of the Compliance API.